Pausing one thread of a Claude Managed Agents session (beta, Claude API) while leaving the others alone requires naming that thread in `session_thread_id`. Omitting the field widens the effect: all non-archived threads of a multiagent session are interrupted, and a single-agent session has just its primary thread interrupted. The event that pauses the agent and hands control back to the user is `user.interrupt`, posted to `/v1/sessions/{session_id}/events`.

```json
{
  "events": [
    {
      "type": "user.interrupt",
      "session_thread_id": "<thread id>"
    }
  ]
}
```